**Stand-in work for spawned helpers**

To show spawning and messaging without a domain task, the Claude Cookbook's async subagents demo (Python, Anthropic SDK, `asyncio`) gives helper agents something trivial to do: pause. A helper must pass an integer `seconds`, with minimum 0 and maximum 10, and the client code waits that long and answers with text such as "slept 2s". The handler receives the tool-use block as `block`:

```python
async def dispatch_sleep(block) -> str:
    s = int(block.input["seconds"])
    await asyncio.sleep(s)
    return f"slept {s}s"
```

The client-side tool that this function serves is called `sleep`.